**Which role do I need to replace the signing secret on a Claude organization webhook endpoint? I'm using my personal key.**

You need `admin`. Organization webhooks are in beta on the Claude API, and when you manage them with a personal key or service account key scoped to the organization, the account's organization role sets the limits:

| Request | Role required |
| --- | --- |
| List or get endpoints | `developer` or `admin` |
| Create, update, or delete endpoints | `admin` |
| Replace a signing secret | `admin` |

The same rules cover an access token with the `org:admin` scope, with one exception: a token scoped to a workspace other than the organization's default workspace can't make any of these requests. An Admin API key can make all of them.